**Q: When I send Claude a JSON schema to control its output, what gets stored, and does that count as zero data retention?**

Claude structured outputs, the feature that makes a response follow a schema you send, carry a zero data retention (ZDR) eligibility of "qualified." Under those terms, your prompts are not stored and Claude's outputs are not stored either. The JSON schema is the single item that gets cached, and it stays cached for up to 24 hours since its last use. Note that the period is measured from the most recent use of the schema, not from the first time you sent it. One more condition applies: there are restrictions for Covered Models, so check whether the model you call falls in that group.